**`Mail.Send`**

`Mail.Send` is a write scope for the local Microsoft 365 connector in Claude Desktop. It enables three actions: sending mail, sending drafts, and forwarding mail. Sending drafts and forwarding have an extra requirement, a mail read scope for the pre-send checks, which can be `Mail.Read`, `Mail.ReadWrite`, or `Mail.Read.Shared`. The connector's standard read set already includes one of these.